**Letting teammates see deployments without changing them**

*Hi all! A few colleagues want visibility into our deployments on Claude Models on Google Cloud (Anthropic managed), but I'd rather they couldn't start or edit anything. Is there a role that fits?*

Give them `roles/claude.viewer`. Deployments have eight IAM permissions, and Viewer holds only the read-only pair, `deployments.get` and `deployments.list`, which User and Admin also include.

The remaining six are limited to `roles/claude.user` and `roles/claude.admin`: `deployments.create`, `deployments.update`, `deployments.archive`, `deployments.run`, `deployments.pause` and `deployments.unpause`. If a Viewer calls a route that needs one of those, Google Cloud rejects it with HTTP 403. Roles are granted on the Google Cloud project.